**Q: Twenty years of deals tells me you can't apply one blanket rule on whether a target's contracts need counterparty consent. Does the closing-checklist skill in Anthropic's corporate-legal plugin treat it contract by contract?**

It does. The closing-checklist skill, in the corporate-legal plugin of the claude-for-legal repository, says that extracting consent requirements from material contracts depends on two things: the default rules of the governing law, and the specific anti-assignment language in each contract. Its instruction to Claude is to research the applicable rule for each contract instead of assuming a default. This guidance belongs to Mode 1, the mode that builds the checklist from the signed or near-final purchase agreement.